Case-insensitive action matching in IAM creates a trap on Claude Platform on AWS. The last four letters of "Profile" spell "file", so a grant or deny on `aws-external-anthropic:*File` reaches `CreateUserProfile`, `GetUserProfile`, `UpdateUserProfile`, and `DeleteUserProfile`. Meanwhile the same suffix pattern fails to match the file listing action, because that name ends in "files". A statement aimed at the Files API alone avoids both errors by naming `CreateFile`, `GetFile`, `ListFiles`, and `DeleteFile` one by one.